**Can I replace our Anthropic organization webhook secret on Friday and roll the new value out to the receiver on Monday?**

That would leave your receiver unable to verify deliveries all weekend. When you call `POST /v1/organizations/webhooks/{webhook_endpoint_id}/regenerate_signing_secret`, the endpoint's old signing secret stops working immediately. From that moment, Anthropic signs every delivery with the new secret, and that includes retries of events first sent before the change.

Schedule both steps together: replace the secret, take the new `signing_secret` from that response, and update the receiver right away. Store it then, because only the responses that create the endpoint or replace the secret include it. Organization webhooks are in beta on the Claude API, so a raw request also needs the `anthropic-beta: webhooks-2026-10-07` header.